Message types like tool, intent and prompt can be translated to a subset of the JSON-RPC messages that MCP Apps proposed for UI-host communication. Those types come from the custom message protocol of MCP-UI, a community project for interfaces on the Model Context Protocol (MCP). When SEP-1865 (created 2025-11-21, now a Final historical record) set out the MCP Apps design, it listed that custom protocol as MCP-UI's approach at the time and as an alternative it had weighed before settling on standard MCP JSON-RPC.